**Q: We've had a Claude Agent SDK agent running for a while now, and I'd love to look at what each tool gave back, maybe kick off a notification after certain ones. Where does that logic go?**

Put it in a `PostToolUse` hook. In the Claude Agent SDK, hooks are callbacks attached to points in the agent loop, and `PostToolUse` fires after a tool returns. It is commonly used for the two things you describe: auditing tool outputs and triggering side effects.

The tool has already run by the time this hook fires. To stop a call from happening at all, use `PreToolUse`, which fires before execution. `PostToolUse` is available in both the Python and TypeScript SDKs, and it runs in your application process, so it doesn't consume the agent's context.